**Q: Does Claude Code's SessionStart hook also fire when I resume an old session, or have I misremembered that?**

You remembered correctly. SessionStart, a hook that runs a command you configure, fires when Claude Code starts a new session and when it resumes an existing one. Whatever the script outputs is added to the conversation context, so Claude starts with that information already loaded. Common uses are injecting git status, loading TODO lists and setting environment context. Anthropic's example loads git status and a TODO file:

```json
{
  "hooks": {
    "SessionStart": [
      {
        "hooks": [
          {
            "type": "command",
            "command": "git status --short && echo '---' && cat TODO.md"
          }
        ]
      }
    ]
  }
}
```